**`claude-haiku-4-5-20251001` is on the supported list for interleaved thinking, so it works like the rest, right?**

It is supported, with a condition. Claude Haiku 4.5 (`claude-haiku-4-5-20251001`) and Claude Opus 4.5 (`claude-opus-4-5-20251101`) are the two exceptions. They interleave, meaning they reason between tool calls, only when you combine extended thinking with the beta. Extended thinking is deprecated, and the beta header is `interleaved-thinking-2025-05-14`.

Changing platforms doesn't lift the condition. It holds on the Claude API, Amazon Bedrock, Amazon Bedrock (bedrock-runtime), Claude Platform on AWS, both versions of Claude Models on Google Cloud, and Microsoft Foundry. On other supported models, such as Claude Haiku 5.5, interleaved thinking is part of adaptive thinking.